Troubleshooting referral tracking, reading analytics, and tracking referrals and affiliate sales are jobs that a user can bring to Claude for a referral or affiliate program. So are the setup and upkeep tasks of drafting a program, configuring its rewards and managing its participants. All of these appear as capabilities on the Claude marketplace listing for the GrowSurf plugin.